**Deprecated `id` field in `DocumentDeleteResponse`**

The `id` field of `DocumentDeleteResponse`, the Claude Compliance API's response for deleting a project document, is deprecated. Callers should use `claude_project_document_id` in its place.

```
claude_project_document_id: string
id: string   (deprecated)
```

The two fields always have the same value, which is the ID of the project document that was deleted, so switching to `claude_project_document_id` does not change the ID that is read.